A company that routes Claude Code's sandboxed commands through its own proxy loses that routing when a developer signs in to an organization managed in the Enterprise Admin Console. The managed proxy ports, `sandbox.network.httpProxyPort` and `sandbox.network.socksProxyPort`, are disregarded, and there is no way to enter them in the console. To restrict where sandboxed commands can connect on macOS, Linux, and WSL2, the admin fills in the console field **Allowed egress hosts**.